Choosing among chat, video, ZVA and scheduled callback at runtime, campaign by campaign, takes four steps in Zoom Contact Center. Campaigns are fetched by API key and their channels are inspected. An item specific to the chosen channel is built with campaign mode, and a previous service that conflicts must be released before the new channel opens. The partner-built Zoom plugin in Anthropic's knowledge-work-plugins GitHub repository calls this pattern the campaign-mode channel router.